Team and Enterprise members whose message box still shows **Chat** and **Cowork** as two options are on the legacy Claude interface, and web and mobile access to Claude Cowork comes with conditions there. For a Team plan, using Cowork on the web and mobile is in beta. For an Enterprise plan, an owner must act first by switching on the setting named **Cowork in the cloud**.